**Why a failing Claude Code hook didn't stop the command**

A hook script detects a problem, exits with code 1, and Claude Code still runs the command. That outcome is expected, because 1 is treated as non-blocking, like every non-zero code but one. In those cases the hook's standard error is logged and work continues. To halt the action and have standard error returned to Claude as context, the script needs the code that blocks on nearly all hook events, which is exit code 2.